Adding an expiry rule to an Enterprise Frontier Safeguards (EFS) bucket in Amazon S3, or removing one of its required lifecycle rules, causes "Test setup" or a subsequent check to fail. The wider rule is that nothing the CloudFormation stack created gets edited after deployment: not the roles or role policies, not the key policy, not the bucket's policy or configuration. One exception exists, which is setting the review file lifetime through `ReviewExpiryDays`.